**Q: When Claude uses a saved login, does it read my password? Could it type it into some other site?**

Your password goes to the site's sign-in page and not into your chat, and a saved login is filled in only on the exact site you saved it for. Password fields are hidden from Claude.

One exception matters: if the site displays the password on the page, Claude may see it. Also keep in mind that once sign-in completes, Claude can see and use what's on the site. Saved logins, which let Claude sign in to websites for you in its browser, are in beta and rolling out gradually on Pro, Max, and Ultra plans in the US.